**5-minute prompt caching: savings factors on two models**

The 5-minute prompt cache, used with no pauses between turns, cut the cost of Anthropic's 20-issue triage sessions by a factor of 7.3 on Claude Sonnet 5.5 and 6.8 on Claude Opus 5.5 at its default `medium` effort. A Claude Sonnet 5.5 session, one conversation of 40 requests, averaged $0.51 USD against $3.70 USD. A Claude Opus 5.5 session averaged $1.02 USD against $6.93 USD. The higher figure in each pair is a re-pricing of recorded token counts, with every input token at the input price and output tokens unchanged.